Repository settings lost two powers in certain Claude Code environments with release 2.1.323: switching off the user's hooks, and enabling or disabling plugins. The change covers two cases. One is a VS Code session opened in a folder that is untrusted, and the other is a self-hosted runner operating under `--trust-workspace false`.